**Q: I noticed that both the design exploration and the quoting skills in Claude for Manufacturing can start from an existing CAD model. Is that two separate features?**

It is one mechanism with two callers, defined in the reference file `adapt-prior-model.md` under the `design-space-explore` skill. The mechanism opens a model that already exists, changes some of its driving parameters, and keeps the result in a new document. Neither caller ever writes to the starting model.

`design-space-explore` uses it at step 4, once per variant, from the engineer's base model; the variant plan supplies the parameters and values. `rfq-to-quote` uses it at step 7, path B, once per quote line, from a different prior part's model that the customer or estimator named. There the changed parameters come from the customer's drawing.